**Before I write a parser, what does one plugin version actually look like in the Plugins API response?**

Here is an example item from the `data` array of List Plugin Versions in Anthropic's Plugins API (Claude Enterprise organizations only):

```json
{
  "id": "pluginver_01KaZmQpRsTuVwXyZ2b4c6d8",
  "components": [
    {"description": "description", "name": "review-pr", "type": "skill"}
  ],
  "content_scan": {
    "assessment": "warn",
    "reason": "credential_exposure",
    "status": "completed"
  },
  "created_at": "2026-03-14T09:26:53.589793Z",
  "created_by": {
    "email_address": "user@example.com",
    "type": "user_actor",
    "user_id": "user_01WxYzAbCdEfGhJkMnPqRsTu"
  },
  "description": "Reviews pull requests against your team's conventions.",
  "display_name": "Code Review Helper",
  "manifest_version": "1.2.0",
  "plugin_id": "plugin_01JyHfbRkZvD1gW7oTqXc3Ne",
  "reach": "contained",
  "release_notes": "Adds a review checklist for database migrations.",
  "type": "plugin_version"
}
```

In this sample, `type` is `"plugin_version"` and the `id` starts with `pluginver_`. Each entry in `components` has `name`, `description` and `type`, and `content_scan` holds `assessment`, `reason` and `status`. The values are examples, so other versions can differ.